**I'm fairly new to this, and I assumed the Vapi plugin for Claude was just a connector and nothing more. Is that right, or does it come with other things?**

It comes with more than that. The Vapi plugin, which the Claude marketplace lists for building, testing and managing Vapi voice AI agents, bundles the Vapi connector with a set of skills. According to the listing, the skills cover nine areas: assistants, prompts, tools, calls, squads, phone numbers, webhooks, structured outputs and simulations. The skills also carry instructions about how Claude should conduct calls, including telling people when a call is recorded. So the connector is one of two components, and the skills are the other.